A release engineer for a smart-home voice assistant wants to switch on production traffic the moment his script finishes pointing a Claude workspace at the company's bucket. The workspace has never had a safety data bucket.

He needs a waiting period. With customer-owned storage in Enterprise Frontier Safeguards (EFS, in beta), attaching a bucket doesn't take effect right away. In the meantime, Sealed Safety Data from a workspace that had no safety data bucket might go to Anthropic-managed storage. Anthropic's servers also don't all pick up the change at once.

After the attach, send only test requests that contain no sensitive data, and watch for new objects under `slab/` or `safeguards-data/slab/`. Keep to test requests until 10 minutes after the first new object arrives. If another workspace already sends data to this bucket, ask your Anthropic account team before sending real traffic.